A refund request, a payment dispute or an invoice above the owner's threshold counts as money moving. A complaint, an escalation or a follow-up email whose tone has sharpened marks an unhappy customer. A change order to approve, or a job to accept or decline, is a decision reserved for the owner. Each of these emails requires the business owner to act personally, so all of them are examples of the "Needs you" bucket in the inbox-manager skill of Anthropic's Small Business plugin.